**Q: Trial is riskier than usual care. How does Anthropic's clinical-trial-protocol skill have Claude handle that?**

Higher risks have to be justified, either by greater potential benefit or by the seriousness of the disease. This is done in the Risk-Benefit Balance part of protocol Section 2.3, Risk/Benefit Assessment, which the clinical-trial-protocol skill in anthropics/healthcare sizes at about 20 lines.

The skill gives Claude four tasks there: weigh the identified risks against the potential benefits, compare them with the risks of standard care or of no treatment, justify any higher risks, and include an ethical justification statement. The README warns that the generated protocol is preliminary and does not constitute an official FDA or IRB determination or approval.